A support engineer maintains a Windows app that stays running for long stretches and wants to know which notification tells it that it must sign in again.

In the Windows Meeting SDK reference of the partner-built Zoom plugin (Anthropic's knowledge-work-plugins repository), the `AuthServiceEventListener` template implements four methods in addition to `onAuthenticationReturn`. `onLoginReturnWithReason(LOGINSTATUS ret, IAccountInfo* info, LoginFailReason reason)` is an empty stub marked `// Handle login status`. `onLogout()` prints "Logged out", and `onZoomIdentityExpired()` prints "Zoom identity expired". The one he is after is `onZoomAuthIdentityExpired()`, whose message says that re-authentication is needed:

```cpp
void AuthServiceEventListener::onZoomAuthIdentityExpired() {
    std::cout << "Zoom auth identity expired - need to re-authenticate" << std::endl;
}
```

The two expiry methods have similar names, so he should check for the `Auth` in the middle. The template only logs the event; the re-authentication code is his to add.